Midway through a spending review for a logistics company's shipment-email parser, the analyst finds that the attempt to fetch Anthropic's Pricing page has failed. He still needs to know what the company pays per token on the Claude API, and he doesn't want to guess.

The Usage and Cost Analytics API offers a fallback to organizations with a credential for it (individual accounts have none). It reports both money spent and tokens consumed, so dividing one by the other yields the effective realized rate, meaning the price the organization actually paid:

```
GET /v1/organizations/analytics/cost     -> amounts, in cents
GET /v1/organizations/analytics/usage    -> token counts

rate = cost amount / matching token count
```

Both reads must cover the same date range, and each amount is divided by the token count that corresponds to it. These calls read reports and consume no tokens. His report should also state that the Pricing fetch failed.